**`thinking: {type: "enabled", budget_tokens: N}` for older models**

This setting enables extended thinking on older Claude models, those before the group that uses adaptive thinking (Opus 4.6+, Sonnet 4.6+, Haiku 5.5, and Fable / Mythos 5/5.1/5.2). The Claude API puts two limits on `N`: it must be at least 1024, and it must be less than `max_tokens`. These TypeScript request properties use the minimum budget:

```typescript
max_tokens: 16000,
thinking: { type: "enabled", budget_tokens: 1024 },
```